A freelance finance writer covers cryptocurrency for a weekly newsletter and already drafts her pieces with Claude. She wants token and wallet analytics in the same place where she writes, and her readers hold assets on several different networks.

The Claude marketplace lists a plugin called Nansen, at claude.com/marketplace/plugins/nansen, that fits this need. Its listing describes it as "Crypto and blockchain analytics for tokens, wallets and Smart Money across Ethereum, Solana, Base, Hyperliquid and more." Smart Money is one of the groups of market participants whose activity Nansen tracks, alongside whales, exchanges and fresh wallets. Because the coverage spans several chains, one plugin serves her stories on Solana tokens and on Ethereum wallets alike. To start, she selects "Add to Claude" on the listing page and signs in with her Nansen account.